Ten minutes is how long the Claude API access token lasts under the configuration below, and the Anthropic SDK refreshes it for the Azure workload. That figure does not describe the Microsoft Entra token.

```json
{
  "name": "azure-inference-worker",
  "issuer_id": "fdis_...",
  "match": {
    "audience": "<APP_ID>",
    "claims": { "oid": "9f8e7d6c-1a2b-3c4d-5e6f-...", "tid": "<TENANT_ID>" }
  },
  "target": { "type": "service_account", "service_account_id": "svac_..." },
  "workspace_id": "wrkspc_...",
  "oauth_scope": "workspace:developer",
  "token_lifetime_seconds": 600
}
```

The other fields point to an issuer, a service account and a workspace, and set the OAuth scope. Together they form a federation rule, here called `azure-inference-worker`.